**Planning a move from Anthropic-hosted Foundry to Azure-hosted Foundry. We use Claude Fable 5.1 and redeem refusal tokens on our retries. What changes for that feature?**

The model list gets shorter. Fallback credit, the Messages API beta that discounts a retry on another model after a refusal, lists only Claude Opus 5.5, Claude Opus 5, Claude Sonnet 5.6 and Claude Sonnet 5.5 on Microsoft Foundry (hosted on Azure). No Fable or Mythos model appears there, and neither does Claude Opus 5.6. Microsoft Foundry (hosted on Anthropic) covers those same four in beta, plus Claude Fable 5.2, Claude Fable 5.1, Claude Fable 5, Claude Mythos 5.2, Claude Mythos 5.1 and Claude Opus 5.6. Of the two, only the Anthropic-hosted offering lists Claude Fable 5.1.